A newsletter editor added her fact-checking list to her research agent's system prompt and told it to confirm each item before finishing. The agent reports that everything passes, yet she finds a quotation that differs slightly from the page it cites.

Putting criteria in the system prompt is allowed and helps a writer aim better. It still leaves the writer grading its own work. As the Claude Cookbook explains for its research writer (default model `claude-sonnet-5-5`), a self-grading writer says it passed whenever it believes it did. It won't refetch a URL it already cited or notice that a remembered quote differs from the page.

Outcomes in Claude Managed Agents (beta `managed-agents-2026-04-01`) supplies the independent check. She sends a `user.define_outcome` event with the assignment as `description` and her list as `rubric`, and a separate grader agent verifies the draft after each writer turn.